The most reliable results, with no distorted figures, is how Claude performed in Triple Whale's own evaluations, which led the company to adopt Claude 3.7 Sonnet as its default agent model. The workloads involve as many as 150,000 tokens of dashboards and metrics, and most AI models, in this account, lose context on large volumes of numerical data while Claude stayed consistently accurate. The assessment comes from Maksim Gorev, an AI Engineer at Triple Whale.